**Incident review: two failures after swapping Claude Haiku 4.5 for Claude Sonnet 5.6**

This example follows a desktop automation agent that uses the Messages API with a computer use toolset and a few user-defined tools. It ran without thinking on Claude Haiku 4.5. The team changed the model ID to `claude-sonnet-5-6` and left its beta headers in place.

*First failure: 400 errors.* The agent still sent the `fine-grained-tool-streaming-2025-05-14` beta header. On Claude Sonnet 5.6, that header returns a 400 error when the request has a computer use or browser use toolset. The team dropped the header and set `eager_input_streaming: true` on each user-defined tool that needed it.

The same audit covered two other headers that Claude Sonnet 5.6 doesn't need. Code coming from Claude Haiku 4.5, Claude Sonnet 4.5, or Claude Sonnet 4 should remove `context-1m-2025-08-07` and `interleaved-thinking-2025-05-14`. The second has no job left, because adaptive thinking runs between tool calls automatically.

*Second failure: responses with no text.* An engineer had set effort to `max`, expecting the best quality. At that level, Claude Sonnet 5.6 can reach `max_tokens` and return no text, and it can also use many more tokens without a better result. Of the five effort levels, `max` is the one to try last.

*Correction.* The usual starting level is `medium`, the default. Since this agent ran without thinking before, the team started at `low`:

```json
{
  "model": "claude-sonnet-5-6",
  "output_config": { "effort": "low" }
}
```

*Follow-up.* The team scheduled a comparison of quality and cost across several levels on its own tasks, because a level might not produce the same amount of thinking on Claude Sonnet 5.6 as on other models.